The running contexts of the Zoom Apps SDK are the values that identify the surface of the Zoom client where a Zoom App is loaded. The partner-built Zoom plugin in Anthropic's knowledge-work-plugins repository lists eight of them. `inMeeting` is the meeting sidebar, `inMainClient` the main client panel and `inWebinar` the webinar sidebar. `inImmersive` is Layers full-screen and `inCamera` is camera mode. `inCollaborate` is Collaborate mode, a shared state context. `inPhone` is the Zoom Phone call app surface, and `inChat` is the Team Chat sidebar.